**Q: Obviousness red flags in ip-legal invention-intake: what are they?**

The obviousness screen of the `/ip-legal:invention-intake` skill, in Anthropic's claude-for-legal repository, names four red flags (🔴), each a prompt for further investigation rather than a finding of obviousness:

- **Known elements combined in a predictable way**, such as putting a known sensor on a known machine to measure a known thing.
- **Routine optimization**, where an existing parameter was tuned and gave better results.
- **Design choice without functional advantage**, meaning aesthetic, ergonomic, or stylistic changes that don't alter how the thing works.
- **Obvious to try**, where the invention is one of a small number of identified solutions with a reasonable expectation of success.